`volumes: *server_mounts` is the line in `docker-compose.yml` through which the `cma-server` service of self-hosted Claude Managed Agents reads the `x-server-mounts` list. To give the service the key that signs agent identity tokens, delete this line from `cma-server`:

```yaml
volumes: *server_mounts
```

Then uncomment the `volumes:` block below it. From that point the service ignores `x-server-mounts`, so repeat in the uncommented block any change you had made to the list.